# Decision guide: reset or remove a Claude Tag channel

A Slack channel configured through the Claude Tag API (beta, for Claude Enterprise organizations only) can be reset or removed. The two operations have different requirements and effects.

**Choose a reset when the sessions and memory should stay.** A reset consists of clearing each setting on the channel. Keep these points in mind:

- The reply mode can't be cleared, so leave it out.
- A response of `runner_pool_restricted` means you should resend the request without the environment setting.
- Afterward, the channel inherits whether Claude is on.
- Claude Tag Bundles attached to the channel itself need a separate step. Detach each one if you want those attachments gone too.

**Choose removal when the channel should leave Claude Tag.** Check these points first:

- Claude normally has to be off. If it is on, either by the channel's own setting or by inheritance, the request returns `400` with `slack_channel_enabled` and the channel remains. Disable Claude on that channel rather than on the workspace.
- An organization under a restricted compliance configuration, zero data retention being one example, has no way to turn Claude off through the API. For that organization, the request removes the channel even with Claude on.
- Plugins, skills, and channel managers on the channel don't block the request.
- A channel that is removed and then set up again gets a different `slch_` ID, the API's identifier for the channel. The previous ID returns `404`.

**Combining the two needs care.** A reset clears the channel's own on or off setting. If the inherited value is on, a later removal fails with `slack_channel_enabled` for organizations subject to that check, until Claude is turned off on the channel.